**Design note: layout of a competitive intelligence dashboard from Claude**

**Purpose.** Claude can build a React-based dashboard that holds competitive intelligence on several rivals. It has two levels: a list view of every competitor, and a detailed battlecard (a guide to selling against that competitor) for each one. The visual style can be set in the prompt, for instance a modern analytics look that is clean, flat and metric-dense.

**Overview page.** The entry point can carry three elements:
- Competitor cards give win rate, trend direction, average deal size and sales cycle at a glance.
- Pattern detection highlights key themes along with how often they occur.
- Comparative metrics place the team's win rate against each competitor side by side.

**Battlecard center.** The card is structured for quick reference during sales calls, and its content can be divided into tabs:
- *Vulnerabilities* lists weak points with questions that expose them, such as "Show me day-one deployment".
- *Talk tracks* supplies exact wording for positioning.
- *Discovery questions* presents trap questions in a grid, such as "Can you restore files in-app?"
- *Objections* runs from the objection, to what to say, to the proof points to cite.
- *Positioning* shows how to reframe a rival's claims, for example turning "military security" toward recovery speed.

**Sidebar.** Red flags signal when to walk away from a deal, such as no timeline, purely feature-driven decisions or zero dissatisfaction with the incumbent. Win metrics sit alongside them. One sample showed a 72% win rate, 2.4× faster close and $147K average won deal.